**Two products, one Anthropic organization: separate cost numbers?**

*We ship a writing assistant and a search feature, both on the Claude API. I assumed we'd need a second organization to know what each one costs. True?*

No second organization is needed. Create a Claude Platform workspace for each product or project, and the usage and costs of each are tracked separately. Workspaces organize API usage inside a single organization, so billing and administration remain centralized.

In your case, make one workspace for the writing assistant and another for search. A Developer API key scoped to a workspace can only access resources within that workspace, so each product can have its own key. Then read each workspace's figures from the Usage and Cost Analytics API.